Some payments in Luis's review queue arrive with a bad signature or an authorization that has already been spent. He builds checkout systems, and he sees no reason for an agent to search past cases or trace accounts on a payment that is invalid from the start.

The Claude Cookbook's MongoDB Atlas fraud-review agent, which runs on Claude Managed Agents, handles this with a hard gate in its system prompt. Its custom tool `verify_mandates` validates the AP2 Checkout and Payment Mandate JWTs for signature, constraints and double-spend. The prompt states the rule this way:

```
HARD GATE: if verify_mandates returns valid=false, constraints_satisfied=false, OR
double_spend_detected=true, call record_decision immediately with decision="reject" and
skip the remaining steps for that transaction.
```

Any one of the three results triggers the gate. `record_decision` is the tool that persists the verdict and an audit event. The skipped steps are the precedent search, the fraud-ring check and the final weighing of evidence.